**A shell tool call with no command in it**

An application executing shell commands for `claude-opus-5-6` through the Claude API may receive a `tool_use` block whose JSON input has nothing to run:

```json
{"restart": true}
```

This input is valid and asks for the bash session to be restarted. It is the one case in which the command may be missing. Any other call names the bash command to execute, as in `{"command": "ls *.py"}`. These two fields, the optional `restart` and the otherwise required `command`, are the inputs Claude sets for the bash tool, `bash_20250124`.